**An automated test can't read the payer from the reply**

Asserting on the body of a successful Claude API reply won't prove that a customer was billed under Linked billing (beta), because the reply doesn't say who paid. This matters because a request naming another linked customer's user profile is billed to that customer's organization with no error. After sending a billed request for your test customer, a second Claude organization of your own, verify the charge in the Claude Console.